Whether a use is fair use is not something a DMCA takedown sender swears to under penalty of perjury; the oath goes to the accuracy of the identification and to authority. A sender is still exposed on the fair-use question, because §512(f), the provision creating liability for knowing material misrepresentations, covers it as well as the sworn matters. This reading of the statute comes from Step 5 of send mode in the takedown skill of the ip-legal plugin in anthropics/claude-for-legal.